**Staring at a refusal payload from the Claude API with fallback on. Which fields tell me whether the backup model was even tried?**

Two of them help. The first is `model`. If every model declined, the response you hold is the last model's refusal, and `model` gives that last model's name.

The second is `stop_details.recommended_model`. It names a model when the fallback model couldn't run because it was rate limited or overloaded. That points to a capacity problem with the fallback attempt.

Don't read too much into an empty `recommended_model`. Rate limiting and overload are only some of the cases in which no fallback runs, so other explanations stay open. After you identify the cause, you can retry on another model yourself if the refusal's category allows it.